**Q: I've built plenty of demo agents, but I'm now designing an exercise for Anthropic's agent-sdk-workshop. What separates a good breakout from one that merely runs?**

A judgment call. Every good breakout (the workshop's term for an agent built around one use case) includes a scenario where the obvious move is wrong and a well-prompted agent catches it. Attendees iterate toward that catch as they change the agent.

One example is an account that looks healthy although its sponsor has left. The obvious reading says the account is fine, and the judgment test is whether the agent notices the departure. Decide on your judgment call before writing any config, and record it in the breakout's README alongside the agent's job and the data it needs.